A "golden answer" is the reference to which an eval compares a model's output. For open-ended questions scored by a person, the Claude Cookbook recipe "Building evals" (March 3, 2024) says the best golden answer is a set of instructions on what to look for in the output. One of the recipe's own examples reads: "A correct answer states that the Kansas City Chiefs defeated the San Francisco 49ers."